# Briefing: fields and tools that business-pulse tells Claude to avoid

The `data_sources.md` file of the business-pulse skill, part of Anthropic's Small Business plugin, records several traps in the connectors it reads. Five are summarized here, each with the correct alternative.

**QuickBooks summary fields.** In the `profit_loss_quickbooks_account` response, the top-level `totalExpenses`, `grossProfit` and `grossProfitMargin` report 0 / 100% against real rows. The file calls this a defect in the response shape and says never to read those fields. Income and expenses come from the report rows or `monthlyBreakdown`.

**A deprecated Xero tool.** `get_contacts_and_receivables` is deprecated in the Xero server and must not be called. Receivables, aging and overdue invoices come from `get_aged_receivables`, alongside `get_cash_position` for the bank balance and `get_profit_and_loss` for month-to-date revenue and the profit-and-loss trend.

**Two Zoho products.** Every Zoho Books call takes an `organization_id` obtained from `list_organizations`. Zoho Desk is a separate connector with its own organisation ID, and it feeds the support section rather than Cash & Finance.

**HubSpot lookups that need IDs.** `get_crm_objects` requires explicit IDs, so pipeline queries run through `search_crm_objects` with type=deals. That tool serves the grouping of deals by stage with summed amount, as well as the filters for deals closed this week, new leads and stalled deals.

**HubSpot properties that do not exist.** The file notes that there is no `hs_last_activity_date` or `hs_lastactivitydate` property. HubSpot's "Last Activity Date" on deals is `notes_last_updated`, and a deal has gone cold when it sits in an open stage and that value is more than 7 days old.